The Hosting cookbook is Anthropic's notebook walkthrough for hosting an agent built with the Claude Agent SDK. It lives on GitHub in the `anthropics/claude-cookbooks` repository, at the path `claude_agent_sdk/07_Hosting_the_agent.ipynb`. Because the file is a notebook, a developer can follow the hosting process step by step. Deployable code accompanies it in the same repository.